# Refactoring notes: moving field names out of a Claude Opus prompt

A library sorts patron comments with a long prompt that lists every field wanted in the reply. A developer rewrites it with structured outputs, the stable Claude Platform feature that makes the response follow a JSON schema sent with the request. These notes record the rewrite, which uses the Python SDK.

**The prompt became one line.** It now consists of the instruction "Classify this feedback:" followed by the comment. The fields to return are declared in a Pydantic class instead.

```python
from pydantic import BaseModel

client = Anthropic()


class Classification(BaseModel):
    category: str
    confidence: float
    tags: list[str]
    sentiment: str


feedback_text = "Helpful staff, but the study room was noisy."
response = client.messages.parse(
    model="claude-opus-4-5-20251101",
    max_tokens=1024,
    output_format=Classification,
    messages=[{"role": "user", "content": f"Classify this feedback: {feedback_text}"}],
)
```

**The class became the argument.** `output_format=Classification` hands the `BaseModel` subclass itself to `client.messages.parse()`, where it defines the shape of the answer.

**Types became explicit.** The confidence score is declared as a number with `float`, and tags are declared as a list with `list[str]`. Category and sentiment remain plain `str` fields in the same schema.

**The model ID kept its date.** `claude-opus-4-5-20251101` is one of two dated IDs in the supported list for structured outputs. The other is `claude-haiku-4-5-20251001`.

**Other Opus choices exist.** Seven Claude Opus models support the feature. Besides the dated one above, they are `claude-opus-4-6`, `claude-opus-4-7`, `claude-opus-4-8`, `claude-opus-5`, `claude-opus-5-5` and `claude-opus-5-6`.